# Reference: how a linked billing link ends

With linked billing (beta), a customer's Claude Console organization is linked to a platform's app so that Anthropic bills the customer for Claude requests that the platform runs. Either party can end the link, and the route determines who hears about it.

| Who unlinks | Where | Email to the customer |
|---|---|---|
| The customer | Linked platforms page in the Claude Console | Admin and Billing members usually get one |
| An Admin in the platform's organization | User profiles page in the Console | None, so the platform should tell the customer |
| The platform | Its back end | Anthropic usually sends one |

Customers may unlink whenever they like. The Linked platforms page is also where they set a monthly spend limit for a platform, and the platform should link to that page from its app. On the platform's side, the User Profiles API can create, list, and update customer profiles.

**Finding out.** The platform's app isn't notified when a customer unlinks. There are two signals: the Link status on the User profiles page, and a 403 error on a customer-paid request for that customer. Neither tells the whole story. A 403 can come from another billing problem, and a Linked status confirms only that a link exists. A linked customer who has run out of credit or reached a spend limit can still have requests refused.

**Timing.** New calls usually stop within about 10 seconds of unlinking. A call that has already started runs to completion, and the customer pays for it.

**In the product.** Display a clear message to the unlinked customer and offer a way to link again.